The dashboard for a podcast-transcript summarizer showed a jump in tokens per episode on the day its developer moved the Messages API calls from Claude Haiku 4.5 to Claude Haiku 5.5. The transcripts were no longer than before, and she suspected that her code was sending text twice.

A tokenizer change can account for the jump. A tokenizer splits text into the tokens that a model counts, and Claude Haiku 5.5 uses the same one as Claude 4.7 and later models. On it, identical input text yields approximately 30 percent more tokens than on Claude Haiku 4.5. That figure is approximate, because the exact increase depends on the content, so her transcripts may land above or below it.

The tokenizer change leaves requests, responses and streaming events in the same shape. What needs her attention is every number she measures or budgets in tokens.